**"You should know": a built-in mod in Claude Code**

"You should know" is a built-in mod, added in Claude Code 2.1.287, in which a side agent watches the session and flags things that you or Claude might miss. Mods are plugins that modify deeper behavior of Claude Code. It is meant for first-party sessions with telemetry on, and this command turns it on:

```
/plugin enable cc-plugin-you-should-know@builtin
```